**Bedrock prerequisites in `/claude-for-msft-365-install:setup`**

`/claude-for-msft-365-install:setup` is the setup wizard in Anthropic's claude-for-msft-365-install plugin, which configures the Claude Office add-in to call an organization's own cloud. Its Bedrock path confirms three prerequisites with the admin. The first is the AWS account ID and a region with Claude model access, usually `us-east-1`. The second is the organization's Azure tenant ID, found in the Entra admin center or with the command below. The third is an `aws` CLI configured against the target account.

```bash
az account show --query tenantId
```